**Q: The Code tab no longer picks up the status of our GitLab merge requests, though GitHub still works. We're on a third-party deployment.**

Check whether your configuration sets `disableNonessentialServices`. Claude Desktop v4.23118.0 (2026-11-05) changed that setting in third-party deployments so that it also stops the Code tab from reading the status of GitLab merge requests and Gerrit changes. GitHub is not affected by this change, which matches the difference you're seeing. Teams that use Gerrit lose change status in the Code tab under the same setting.